The seating chart generator of an event ticketing tool runs in short-lived workers. When an organizer leaves the page, the worker abandons the job, and the developer wonders whether it must contact Claude before exiting.

It doesn't have to. The job is an async tool call on the Claude API (one that reports `running` and finishes later), and it's closed with a `failed` result. Once the application has stopped work on the conversation, writing that result into the stored `messages` is enough; it takes effect the next time the conversation is sent.

An organizer who cancels one chart and keeps chatting is a different case: there the `failed` result goes out with the next request. If Claude's last response holds a server tool call or an MCP connector call with no result, the separate rules for requests with server tools apply.